**Q: Tightening validation on an MCP event's subscription arguments only affects new subscribers, doesn't it? The existing ones already got through.**

Existing webhook subscribers are affected too. In the MCP Events extension (SEP-3415, created 2026-10-05, for protocol revision `2026-07-28` and later), a webhook subscription is refreshed by calling `events/subscribe` again before its TTL expires, and that refresh re-sends the subscription's `arguments`. If your stricter schema rejects them, the refresh fails with `InvalidParams`.

For that reason, an event type's `inputSchema`, the JSON Schema for valid subscription arguments, SHOULD NOT be tightened so that previously accepted `arguments` become invalid. When you do need stricter rules, treat them as a breaking change, which SHOULD be published under a new event name and served alongside the old one for a migration period.